**Q: What coefficients does the Zoom plugin's Windows Video SDK skill use to turn YUV420 into RGB?**

It uses ITU-R BT.601 with integer arithmetic. First it offsets the samples: C = Y − 16, D = U − 128 and E = V − 128. It then multiplies by fixed coefficients, adds 128 and shifts right by 8 bits. Each result is finally clamped to [0, 255].

```cpp
int C = Y - 16;
int D = U - 128;
int E = V - 128;

int R = (298 * C + 409 * E + 128) >> 8;
int G = (298 * C - 100 * D - 208 * E + 128) >> 8;
int B = (298 * C + 516 * D + 128) >> 8;

R = (R < 0) ? 0 : (R > 255) ? 255 : R;
G = (G < 0) ? 0 : (G > 255) ? 255 : G;
B = (B < 0) ? 0 : (B > 255) ? 255 : B;
```

This conversion is for frames from the Zoom Video SDK's Raw Data Pipe. The skill notes that it is CPU intensive and can drop frames.